**We have two Claude workloads: one-off ticket tagging and a research agent that makes dozens of tool calls. Which one should use message threads?**

The research agent. Message threads, a Messages API beta (header `message-threads-2026-08-12`), are meant for conversations with many turns, such as an agent's tool loop or a long chat. Without a thread, each turn uploads, validates and tokenizes the entire conversation again. With one, the server keeps the history for a short time and each later request carries only the new messages. As your agent's conversation grows, its requests stay small and time to first token stays lower and steadier. A one-off tagging call has no later turns, so there is no repeated history for a thread to spare you.